**I wrote attachment paths relative to wherever my adapter script runs. Is that what hillclimb expects, and will a 5 MB scan be embedded?**

No on both counts. In hillclimb's `state.json` (schema v2), a path in an `Attachment`'s `ref` is relative to the flow root, such as the `.claude/hillclimb/<flow>/` directory in the built-in layout. A path isn't the only option: `ref` can also hold a `data:` URI or a URL. As for embedding, the build inlines paths under 2 MB as `data:` URIs. Your 5 MB scan is over that limit, so `report.html` offers it through a download chip.

```json
[
  { "ref": "inputs/thumbnail.png" },
  { "ref": "https://example.com/spec" }
]
```